An operations specialist wants to share one plugin with two departments that track their work in different tools. Naming a single product in every file would suit only one of them.

The example `CONNECTORS.md` in the create-cowork-plugin skill, part of Anthropic's knowledge-work-plugins repository, describes a convention for this. It says: "Plugin files use `~~category` as a placeholder for whatever tool the user connects in that category. Plugins are tool-agnostic." A plugin file therefore writes something like `~~project tracker` in place of a product name.

The same file documents the plugin's connectors in a table with four columns: Category, Placeholder, Included servers and Other options. The header and first row look like this:

```markdown
| Category | Placeholder | Included servers | Other options |
| --- | --- | --- | --- |
| Project tracker | `~~project tracker` | Linear | Asana, Jira, Monday |
```

She can add one row for each kind of tool that her plugin mentions.